When an organization's design system plugin is missing for users of Claude Desktop on third-party (3P), the app's log can name the cause. A design system supplies the brand and style templates for Design and Slides. Three keywords matter, `unpinned`, `external` and `unverified`, and each one that appears with the plugin's name points to a different fix. Finding no line for the plugin at all calls for a separate set of checks. The place to look is `main.log`, inside the app's logs folder.